`start()` is called once on each client at the end of the Zoom Rivet multi-client example, which belongs to the Zoom plugin in Anthropic's knowledge-work-plugins repository. Both calls are awaited inside an async function and come after the `help` and `channels` slash-command handlers have been registered. The `TeamChatClient` instance starts first and the `ChatbotClient` instance second:

```javascript
await teamchatClient.start();
await chatbotClient.start();
```